Delegation from Claude Fable 5.2 to Claude Sonnet 5.5 subagents was a tradeoff rather than a free saving on Anthropic's internal defect-search benchmark on Claude Managed Agents. The orchestrated setup, with a pre-release Claude Fable 5.2 at `high` effort, fell short of Claude Fable 5.2 working alone at every effort level. Its mean F1 was 3.2 points under the solo `low` result, 4.3 under `medium`, and 7.5 under `high`. In return, cost per run was 54%, 56%, and 71% lower against those same three levels.